Every ad in Dmitri's ChatGPT Ads plan for a language school is lumped together, they all point to the home page, and their names are things like "new test 2". When the owner asks which course is attracting students, he can't read the answer from his own setup.

OpenAI Ads Optimizer by Automations.app, a Claude marketplace plugin of independent educational skills for ChatGPT Ads, includes a skill named ad-group-architecture. Its listing says it creates "a clean hierarchy with meaningful themes, distinct destinations and analysis-friendly names." Those three parts match Dmitri's three problems: groups built around themes such as Spanish or business English, a separate destination for each, and names he can use when analyzing results. Automations.app makes the plugin, and OpenAI neither endorses it nor is affiliated with it.